**Checking that a Claude Code mod allows or refuses the right mods**

A mod that decides whether other mods may load has nothing to decide on when it is tested alone, and it also has to sit at its proper place in the load order. In Claude Code such a mod is a policy mod, one listed by an organization in `prependPlugins`. Its TypeScript test solves both problems: a call like `tier('prepend')` positions the mod under test, and an options object such as `{ plugins: [runner] }`, passed to `test`, provides an inline second mod named `runner` to judge. You then run the file with `claude plugin test`.